A product counsel at a lending company learns that the business wants to launch a tool that scores loan applications. She needs one written document that records what the tool does, what could go wrong and whether launch can proceed.

The `aia-generation` skill covers this job. It belongs to the ai-governance-legal plugin in Anthropic's GitHub repository anthropics/claude-for-legal, and it runs an AI impact assessment (AIA). The assessment has five parts: structured intake, risk analysis, regulatory classification for each regime in scope, a policy consistency diff that compares the system with the company's AI policy commitments, and a recommendation with conditions. It is written in the house style learned from the team's seed impact assessment. Like every output of the plugin, the result is a draft for attorney review, so the counsel still reviews, verifies and decides.